Did quality hold, how many tasks were ended, and how bad is the worst case now? Those three questions replace "is the wait on the chosen metric shorter?" for one category of latency change to a Claude API workload. A change in this category can be marked "kept", meaning that it did its job on the workload, on the strength of those answers. The category is the limit, and a measured latency search on an eval judges it separately from other changes.